**I've been building an app on Claude Sonnet 5 through the API, and a teammate mentioned that Anthropic posted something about its pricing in August 2026. Am I right that my rate didn't change?**

You're right. Anthropic's changelog entry on Claude Sonnet 5 pricing, dated August 10, 2026, applies to API accounts, and it told developers: "You can keep building on it at the price you have today." That price was $2 per million input tokens and $10 per million output tokens. What the entry changed was the status of those rates, which went from introductory pricing to the standard price for Claude Sonnet 5, while the amounts themselves stayed the same.